**Worked example: one study session on outliers with Claude on Claude.ai**

A statistics student opens a Claude.ai chat and writes that they are learning linear regression and can do the formula but don't get it. They ask for something where they can mess with the data points themselves, watch what happens to the line, and feel why one weird point can throw the whole fit off.

**Step 1: build and break.** Claude produces an empty scatter with toggles for residuals (how far off a point is) and influence (how much the fit depends on a point, drawn as a halo). The student places points, adds an outlier, and sees the line pull toward it. The squared-distance weighting, in which big misses count more, becomes visible, and dragging shows how residual and influence differ.

**Step 2: ask for the math.** One observation raises a question, so the student writes: "The influence halo grew when I moved the point sideways but barely changed when I moved it up. Show me the leverage formula and where horizontal distance shows up in it." Claude builds a second visual underneath that shows the formula at work.

**Step 3: overlay a comparison.** Next the student asks for a robust regression on the same points. Claude adds it to the original canvas, where both lines stay visible, and dragging the outlier shows how each responds.

**Step 4: put it in words.** Finally the student asks Claude to write up what they now understand, since a written version often exposes the next gap.